**Q: New to auto mode in Claude Code. When it blocks something Claude tries to do, what does Claude actually get told? Is it supposed to stop and wait for me right away?**

Claude Code 2.1.268, released September 10, 2026, improved the message that Claude receives when auto mode denies an action. The message names the rule that blocked the action. It also asks Claude to do two things before stopping to ask you: try a safer method, and finish any unrelated work. So the denial message does not tell Claude to halt immediately. It directs Claude toward a safer route and the remaining independent tasks first, and toward asking you after that.